Brand alignment, typography, color usage, imagery and layout are five of the axes on which one startup scored AI-generated design, and a sixth asked whether common design tropes had been avoided. Vision capabilities supply the measurement of brand quality along each axis. The scoring belongs to the creative evaluation at Mutiny, a maker of branded sales assets, which built it when choosing a model and has continued to depend on it while iterating.